Moving an agent from a cloud environment to one's own container changes how its results are retrieved in Claude Managed Agents (beta). The automatic capture of `/mnt/session/outputs/` is gone, since that directory is missing there, and the worker that executes the tools sends no deliverables anywhere. The replacement has two parts: the system prompt tells the agent the full path of an output directory located under the working directory, and the developer gathers the files found there. This is the procedure for self-hosted sandboxes, configured as `config: {type: "self_hosted"}`.